Working alone on a chess-training site, a freelancer signed up for Claude Console under his own name. He now wants a small script that lists his keys and switches off old ones, but he can't find any way to make the administrative credential that it needs.

The script he has in mind uses the Admin API, which manages an organization's members, workspaces, invites and API keys in code. An individual Claude Console account can't create an Admin API key at all, which explains the dead end.

The missing step is to set up an organization. He does that in the Claude Console, on the Organization settings page at `platform.claude.com/settings/organization`. In a Claude Console organization, only members with the admin role can provision a Console Admin API key, so that is the role needed to create the script's credential.